To have an agent run every day at 8:00 PM Los Angeles time, a developer using the Claude Managed Agents beta writes the time as five POSIX cron fields and names the zone with its IANA identifier. The fields read minute, hour, day of month, month and day of week, so 8:00 PM daily is `0 20 * * *`. These two values go into the `expression` and `timezone` keys of a scheduled deployment's `schedule` object, shown here as request JSON:

```json
"schedule": {
  "type": "cron",
  "expression": "0 20 * * *",
  "timezone": "America/Los_Angeles"
}
```